Samir works the IT help desk at a design agency. An employee is on the phone because a meeting embedded in a vendor's web page will not let her in, and the call starts soon. He needs checks that she can run herself.

The Zoom plugin for Claude, found in Anthropic's knowledge-work-plugins repository, has a Meeting SDK web reference on join timeouts and browser restrictions, and its first two debug steps suit this moment. Step one is to try from a different network, such as a hotspot. The reference gives the reason: this isolates policy blocks quickly, and it counts organization policy blocking WebSocket, media or Zoom domains among the common root causes. Step two is to disable ad blockers and privacy extensions for the site.

Samir asks the employee to connect through her phone's hotspot and retry, then to turn off those extensions for that site.